Before letting an AI tool take on more of his team's work, a QA manager wants a way to say whether its output is right by his team's standards. "The path to an AI-native SDLC: where and how to start", Anthropic's December 17, 2026 article on adopting AI across the software development lifecycle, answers this with evals. It defines evals as test cases that define correct results for a team. The article advises looking for these cases in the team's own repos. Building a small eval set is part of Step 1, in which engineering, security, product and release agree on overall targets. The other parts of that step are setting measurable goals, setting risk levels and assigning owners. The manager can therefore start by going through his team's repositories for cases where the correct result is known.